**Telling apart three ways authentication setup can fail**

A caller of the Anthropic SDK for TypeScript can distinguish three failures by error class. If a token exchange drops its connection, it is treated like any other request and raises `APIConnectionError`. If the token endpoint answers the exchange with a refusal, the result is `WorkloadIdentityError`. When neither the options nor the environment yield the credentials, workspace ID or project, the SDK raises `AnthropicError`. This mapping is set out in the CLAUDE.md file of anthropics/anthropic-sdk-typescript.